`created_at` on an `org_security_control_attestation_updated` activity, the Activity Feed record of a Security posture attestation change in Anthropic's Compliance API, has two meanings depending on the origin of the change. For a change that a person made, it is the time of that change. For an automatic change, it is the time at which the change was recorded, and that moment can be later than the change itself.